Installing packages while keeping a cloud environment's network access limited calls for two sibling attributes under `config.cloud`: a `networking.limited` policy with `allow_package_managers = true`, and a `packages` map. The Anthropic Terraform provider's documentation demonstrates this pattern in its example for the `anthropic_beta_environment` resource, an environment named "python-data-analysis":

```terraform
config = {
  cloud = {
    networking = {
      limited = {
        allow_package_managers = true
        allowed_hosts          = ["api.example.com"]
      }
    }
    packages = { pip = ["pandas", "numpy"] }
  }
}
```

That environment name, the host `api.example.com` and the packages `pandas` and `numpy` are only samples.